**What is the Zebra BI plugin I keep seeing in the Claude marketplace?**

Zebra BI is a plugin for Claude that packages two things together: the Zebra BI MCP connector and a set of skills that put that connector to work. With both in place, Claude can produce interactive charts and tables of your business data in the IBCS style, explain variances, and build data stories. The plugin's marketplace listing presents the connector and the skills as a single bundle, with an "Add to Claude" button.